**Q: Does the Claude apps gateway need a database? I'm writing my first `gateway.yaml` and hoped to skip that part.**

You can't skip it. `store` is one of the five required sections of `gateway.yaml`, the YAML file that configures a Claude apps gateway deployment. It points the gateway at a PostgreSQL database, where device grants and rate-limit counters are kept.

Only one field in the block is mandatory: `postgres_url`. The value is a URL starting with `postgres://` or `postgresql://`, and it must name a single host. A comma-separated list of hosts isn't accepted. Since the URL counts as a secret, reference it through an environment variable, which the gateway resolves at boot:

```yaml
store:
  postgres_url: ${POSTGRES_URL}
```